A choir's rehearsal planner on Claude Fable 5.1 exports chats as plain text wrapped at 80 columns and later reloads them. The next request to the Claude API returns a 400 stating that a block "cannot be modified".

That error is `thinking_modified`, a separate 400 within preserved thinking. It appears when the text of a replayed thinking block differs from what the API originally returned. Re-wrapping counts, and so do truncating, summarizing, trimming or reformatting. The request-comparison script `prefix_diff.py` flags it as `! the thinking text of the block in messages[i] differs`.

The export format is the culprit, since it inserted line breaks into Claude's reasoning. Keep the wrapped version for reading only, store the thinking blocks separately byte for byte, and replay those stored originals.